Catching a meaningful share of common vulnerabilities in AI-generated code before shipping is possible with an initial review pass, though that pass cannot stand alone. Security tooling is still needed, and when the stakes are higher a human reviewer is needed as well. These are the terms on which Anthropic's Founder's Playbook, its guide to building an AI-native startup, recommends a first-pass security review by Claude during the minimum viable product stage.